A nonprofit coordinator spent half an hour answering Claude's questions about how she structures volunteer meeting notes, and Claude produced a file at the end. When she checks her list afterward, the new routine isn't there, and she fears she has to start over.

She doesn't need to repeat the interview. The file contains her custom Skill, a set of instructions and resources that teaches Claude her workflow. Normally, choosing Save skill on that file adds it to the Skills list. When a Skill created with Claude doesn't appear, it can be added manually:

1. Download the file Claude created.
2. Open Customize > Skills from the left sidebar.
3. Click Add, then Upload skill.

Once it is in the list alongside Anthropic's built-in Skills, Claude invokes it automatically whenever she works on a relevant task.